**How desk_agent's tasks were made**

`desk_agent`, the auto-claims eval behind the Claude Cookbooks latency cookbook, has 154 tasks in `data/final/`: 50 letters, 54 quotes and 50 pre-screens. They were generated once from a fixed seed, which is recorded in `meta.json`, and loading the tasks never generates anything. Each task's answer key is computed by a solver that applies the rules of the eval's policy manual. As a result, every key follows from the manual and the task's own material.